A saved setting can be overridden in practice. One feature may depend on another, the organization's type may supply a default, a feature-availability rule may apply, or a regulatory restriction such as HIPAA may take effect. Reading only the last-stored configuration would miss these adjustments. To see the state that remains once all four have been applied, call `GET /v1/compliance/organizations/{org_uuid}/settings`, which Anthropic's Compliance API names Get effective organization settings, and expect that some values may not equal the administrator's choice.